**Path re-checks before Claude Code v2.1.251**

Versions of Claude Code earlier than v2.1.251 re-checked where a path resolved only for file writes. A link replaced after the permission check could therefore send a read or search to a different location with no message. Of the path refusals, those versions show just three, all for writes: `its parent-directory symlink resolution changed after permission was checked`, `Refusing to write through symlink: <path>`, and `Refusing to write into symlinked directory: <path>`.